`.github/egress-firewall.yaml` is the network allow list of the anthropics/claude-agent-sdk-typescript repository. It lists the hosts that GitHub Actions jobs calling Claude may reach. The list is in addition to any hosts that GitHub's firewall allows by default. When a coding agent adds a host, the repository's CLAUDE.md directs it to follow the header of the allow list file itself.